On Linux, microphone access trouble in a voice assistant can come down to group membership. The step to take is adding the current user to the group named `audio`, followed by logging out and logging in again:

```bash
sudo usermod -a -G audio $USER
```

This is the Linux entry among the microphone permission fixes in the ElevenLabs <> Claude cookbook, Anthropic's guide to pairing ElevenLabs speech processing with Claude, kept in the claude-cookbooks repository.